`F<n>.md` is the markdown note that the Claude Security plugin for Claude Code writes beside each unit (one selected finding) of a fix job. For a patch that was written, it carries the panel-of-agents trust label, the summary, the claims, the diffstat, the tests run, the outcome of `git apply --check` and instructions for applying the patch. The report path inside the apply command is shell-quoted, which keeps the command pasteable when a parent directory's name contains a space.